Daily revenue summaries, cash flow, and both accounts receivable and accounts payable can be viewed from Claude by a business that runs on the Bling ERP. This view of financial health comes from Bling MCP, a Model Context Protocol connector in the Claude marketplace. The plugin's tool list has `listAccountPayables`, `createAccountPayable`, `createAccountReceivable`, `getAccountReceivableBoletos` and `getBordero` among its entries.